**Q: I pay for Claude Max, so I assumed I could add Claude Tag to my company's Slack with it. Where do I turn it on?**

A Max subscription doesn't include it. Claude Tag, which is Claude working in a team's Slack channels, is available on Team and Enterprise plans on Anthropic's first-party service. None of the individual plans offer it, which rules out Free, Pro, Max, and Ultra. It also isn't available for third-party deployments.

To use it, your company needs a Team or Enterprise plan on claude.ai, which you can start at claude.com/pricing. An Owner of that Claude organization then runs setup at `claude.ai/admin-settings/claude-tag`.